**FFmpeg in the Zoom Meeting SDK Linux setup**

FFmpeg is an optional dependency in the Meeting SDK Linux reference of the partner-built Zoom plugin (anthropics/knowledge-work-plugins), where its stated purpose is video processing. The reference names the same four packages for Ubuntu 22/23 and for CentOS 8/9, and only the package manager changes:

```bash
# Ubuntu 22/23
apt-get install -y libavformat-dev libavfilter-dev libavdevice-dev ffmpeg

# CentOS 8/9
sudo yum install -y libavformat-dev libavfilter-dev libavdevice-dev ffmpeg
```